Adding an MCP server's tools to a Claude Managed Agents agent does not mean giving up the agent toolset. A Go program creating the agent through the beta `client.Beta.Agents.New` can request both, with one list entry apiece. This example keeps the agent toolset with web fetch disabled and adds the tools of a server declared under the name `github`:

```go
tools := []anthropic.BetaAgentNewParamsToolUnion{
    {OfAgentToolset20260401: &anthropic.BetaManagedAgentsAgentToolset20260401Params{
        Configs: []anthropic.BetaManagedAgentsAgentToolConfigParamsUnion{
            {OfWebFetch: &anthropic.BetaManagedAgentsWebFetchToolConfigParams{Enabled: anthropic.Bool(false)}},
        },
    }},
    {OfMCPToolset: &anthropic.BetaManagedAgentsMCPToolsetParams{MCPServerName: "github"}},
}
```

The two variants, `OfAgentToolset20260401` and `OfMCPToolset`, share the agent's `Tools` field.